**The policy is on, so where is the log?**

Sofia runs endpoint management for a retail chain. Last week she switched on Office logging for a store planner whose Excel hangs during Claude for M365 sessions, in which Claude works inside the Office app. It hung again this morning, and she needs to find what Office recorded.

She is looking for the Office Telemetry Log, which can list add-in CPU and runtime error events. Once the `EnableLogging` policy is turned on, the log is in this folder on the planner's PC:

```text
%LOCALAPPDATA%\Microsoft\Office\16.0\Telemetry
```

Sofia opens the folder and looks for events near the time that the planner reported. The log covers only the period after `EnableLogging` was turned on, so earlier hangs are not in it. This Office record exists on Windows only.